Reading a `SKILL.md` file or running a bundled script requires a filesystem and a shell, so a Skill needs somewhere to execute. On the Claude API, that place is a container belonging to one specific tool. A request that names `pdf` or a custom Skill in `container.skills` therefore has a prerequisite: it must also include the code execution tool, without which Agent Skills cannot be used through the API.